Your AWS account ID, the bucket's name and the AWS region are the three things to hand over before applying the Terraform setup, if another company provides Claude to you and you hold the Enterprise Frontier Safeguards (EFS) bucket in Amazon S3 yourself. The company needs them ahead of time because it is the party that registers the bucket. When Terraform finishes, let the company know. Verification is then in its hands rather than yours: the company presses "Test setup" in the Claude Console.